Priya, a front-end developer, added lint permissions to two different JSON files and could no longer tell which one Claude Code had picked up. She had been testing by asking Claude to run the linter and waiting to see whether it prompted her.

Claude Code has a direct check for this. Inside a session, she runs:

```text
/status
```

The **Status** tab includes a line labelled `Setting sources`. It names each settings source that is currently active, for example `User settings` (her personal `~/.claude/settings.json`) or `Project local settings` (the project's `.claude/settings.local.json`). Empty files are skipped, so a file that exists but holds nothing does not appear on that line. If Priya's personal file shows up there after she saves it, Claude Code has loaded it.